A non-lawyer preparing a legal hold without attorney review needs something to bring to a lawyer, and possibly a way to find one. The Litigation Counsel plugin (`litigation-legal`) in anthropics/claude-for-legal points to the regulator's referral service as the quickest route, for example the US state bar or, in England & Wales, the SRA/Bar Standards Board. It also produces one page listing the matter and trigger, proposed scope and custodians, the preservation rule for the forum, known spoliation exposure, the too-broad and too-narrow risks, and questions for the attorney. That brief comes from `/legal-hold`.